Your Anthropic account team handles two default key situations for Google Cloud Storage buckets used as customer-owned storage in Enterprise Frontier Safeguards (beta). The first is being unable to set the bucket's default key back to the one it had at activation. The second is wanting to use another key. In either case, contact them before you register a new bucket with a new name and apply a new setup file from a new empty folder.